Submitting a subscription quote for provisioning in the Zoom Commerce API is a PATCH request to `/commerce/quotes/{quoteReferenceId}/fulfillment`, and its operation ID is `provisionQuote`. Changing a Zoom partner's subscription quote uses the same method without the `/fulfillment` suffix, on `/commerce/quotes/{quoteReferenceId}`, under the operation ID `updateQuote`. Both are recorded in the Zoom plugin's Commerce reference in the anthropics/knowledge-work-plugins repository.